Dana runs support tooling for a furniture retailer and calls Claude through Google Cloud's Vertex AI to draft replies to customers. Some drafts are excellent and some miss the point. Her habit is to throw the prompt away and write a new one from scratch whenever a bad draft appears.

What she needs is prompt engineering as Claude Academy's course Claude with Google Cloud's Vertex AI describes it: taking a prompt that is already written and improving it so that its outputs become more reliable and higher in quality. The work is iterative. Dana keeps her existing text as the basic prompt, evaluates how well it performs, and then systematically applies engineering techniques to improve it. Her current prompt becomes the material she refines over several rounds.